**Can my error handler read the `401` from Anthropic's token exchange and branch on the cause, say bad signature versus wrong audience? This is a Kubernetes pod using federation.**

The response gives you nothing to branch on. When a Workload Identity Federation (WIF) exchange is rejected, meaning Anthropic declines to swap the pod's service account token for an access token, the `401` `authentication_error` is opaque and carries the message `Authentication failed`.

The deny reason is kept in the Claude Console. Open Workload identity and switch to its history tab, which is the authentication history page:

`https://platform.claude.com/keys/workload-identity?tab=history`

A practical handler logs that the exchange was denied and includes this URL, so the person debugging knows where to look up the cause.